Month-end close is under way at an accounting software vendor, and the finance channel has had Claude working on reconciliations all afternoon. A developer's change, which hands Claude one more add-on in Slack, sits labelled "config only, merge anytime."

The label understates it. The change updates the plugins of a Claude Tag Bundle, which gives Claude tools in the Slack channels and workspaces it's attached to, through the Claude Tag API (beta, Claude Enterprise organizations only). Two effects follow. An added plugin runs code: its hooks and MCP servers run in the sessions that use the Bundle. The update can also interrupt work, ending a running session in a channel that uses the Bundle and starting a new one in its place.

The developer therefore has the plugin's hooks and MCP servers reviewed as code and holds the merge until the close is finished.